**Our staff use Claude chat and projects, not just Claude Code**

*Everything I've found so far measures coding. Most of my colleagues are in sales and operations and mainly use chat and projects. We're a Claude Enterprise customer. Can I get numbers that include them?*

You can, through the Claude Enterprise Analytics API. Its scope is the whole organization, and it spans Claude products: chat, projects, Claude Code and more. The data it reports falls into engagement, adoption and cost, and it is available to Claude Enterprise organizations.

What you probably came across is the Claude Code Analytics API, a separate API that reports Claude Code productivity for organizations on the Claude Platform. The Enterprise one has its own credential, called an Analytics API key, which is created in claude.ai rather than in the Claude Console.